**Claude Desktop requirement for Cowork projects**

Projects in Claude Cowork, the workspaces that group related tasks along with their own files, context, instructions, and memory, depend on Claude Desktop. Specifically, they require the latest version of that app. The address claude.com/download covers both situations a user can be in: downloading Claude Desktop, and updating a copy that is already installed.